**`after_id` and `before_id` on List Users**

`after_id` and `before_id` are the optional cursor parameters of the Claude API's beta List Users endpoint, `GET /v1/organizations/users`. A cursor is the ID of an object that marks a position in the list. With `after_id`, the endpoint returns the page immediately after that object; with `before_id`, it returns the page immediately before it.

```bash
curl "https://api.anthropic.com/v1/organizations/users?after_id=user_01WxYzAbCdEfGhJkMnPqRsTu" \
    -H 'anthropic-version: 2026-10-21' \
    -H "Authorization: Bearer $ANTHROPIC_API_KEY"
```